Wispr Flow's listing in the Claude marketplace explains how the integration works after it is connected. Claude can query the user's Wispr Flow account in natural language and surface the right meeting, transcript or note when the user needs it. On the matter of access, the listing states that everything stays tied to the user's account and is accessed only when the user asks.